# Worked Example: OAuth Through `/feature-dev`

This example follows a request through Phases 2 to 4 of the 7-phase workflow in Anthropic's Feature Development Plugin, using samples from the plugin's README. The developer launches the interactive workflow with a feature description, although the bare `/feature-dev` command is also accepted:

```bash
/feature-dev Add user authentication with OAuth
```

**Phase 2, Codebase Exploration.** Agents named `code-explorer` study the existing code. Their tasks include finding similar features and tracing how they are implemented, mapping the architecture and abstractions of an area, and analyzing the current implementation of a related feature.

**Phase 3, Clarifying Questions.** The workflow reviews those codebase findings together with the feature request and identifies what is underspecified. It considers edge cases, error handling, integration points, backward compatibility and performance needs. All questions arrive in one organized list:

```
Before designing the architecture, I need to clarify:

1. OAuth provider: Which OAuth providers? (Google, GitHub, custom?)
2. User data: Store OAuth tokens or just user profile?
3. Existing auth: Replace current auth or add alongside?
4. Sessions: Integrate with existing session management?
5. Error handling: How to handle OAuth failures?
```

Nothing proceeds until the developer answers. The README labels this phase critical because it ensures that nothing is ambiguous before design begins.

**Phase 4, Architecture Design.** Agents named `code-architect` produce alternative approaches. Claude reviews all of them, forms an opinion on the best fit for the task, and presents a comparison with trade-offs and a recommendation. The README's sample ends this way:

```
Recommendation: Approach 3 - gives you clean boundaries without
excessive refactoring, and fits your existing architecture well.

Which approach would you like to use?
```

The preference is left to the developer.